By default, the Claude Messages API's threshold compaction (beta, header `compact-2026-01-12`) summarizes a conversation when input tokens reach 150,000. That point can be moved, but never below 50,000 tokens, and input token count is the sole measure available for it. The setting responsible is the `trigger` object on the `compact_20260112` edit in `context_management.edits`. When omitted, it takes the value `{"type": "input_tokens", "value": 150000}`.